Workspace members, workspace teams and identity each have a tool among a set of 23 available to Claude for one customer relationship management (CRM) product. The tool for members is `list-workspace-members`, the tool for teams is `list-workspace-teams`, and the identity tool is `whoami`. The full set makes up the Attio integration, as shown on Attio's page in the Claude marketplace.